The bill for a customer-owned bucket goes from the cloud provider to the customer, and it includes data egress as well as reads and writes, just as for other storage. Anthropic adds no fee for writing safety data there under its Zero Data Retention beta for eligible organizations. Claude API prices, rate limits, and model behavior are also the same after an organization turns on that beta, Enterprise Frontier Safeguards (EFS).